**Q: When does /math-proof:siege refuse to resume?**

There are two cases in which the math-proof plugin's `/math-proof:siege` skill finds an existing `state.md` in the run directory and stops rather than continuing. The first is when the directory holds a run on a different problem from the one you gave; it says so in one sentence. The second is when the problem matches but `state.md` records "phase: finished". That run is complete, so the skill tells you where `proof.md` is, and where `result-so-far.md` is if that file exists. In both cases it points out that `DIR=<another directory>`, the setting that chooses the run directory, gets you a fresh run.